**Q: I've wired up plenty of chat integrations, and I want to track installs and removals of our Zoom Team Chat bot. Which webhook events cover that part of the lifecycle?**

A: The Team Chat webhook guide in the Zoom plugin, a partner-built Claude plugin in anthropics/knowledge-work-plugins, lists three events tied to setup and lifecycle rather than to chat activity. `bot_installed` fires at installation, when the bot is added to an account. `app_deauthorized` fires at uninstallation, when the bot is removed from an account. Those two are the ones for tracking installs and removals. The third, `endpoint.url_validation`, fires at setup only: Zoom sends it when the Bot Endpoint URL, the address that receives your webhooks, is configured or changed.